**Decision guide: when a remote MCP server suits your Claude Code setup**

Claude Code reaches third-party services through MCP servers, which expose tools and resources to it. Anthropic announced support for remote servers, as an alternative to local ones, on June 18, 2025. These questions match common situations to what Anthropic said about the remote option.

**Do you want to avoid managing server infrastructure?** Anthropic calls remote servers the lower-maintenance choice compared with local servers. Responsibility for updates, scaling and availability sits with the vendor. Your part is to add the vendor's URL to Claude Code, with no manual setup.

**Would you rather not handle API keys?** Remote MCP servers work with Claude Code's native OAuth support, which Anthropic says keeps connections to your existing accounts secure. One authentication to your servers is enough, and Claude Code handles what follows, so there are no keys to manage or credentials to store.

**Do you debug problems tracked in Sentry?** With the Sentry MCP server integrated, Sentry's errors and issues are accessible from Claude Code. You can then debug with the context of those issues while staying in your terminal.

**Is your service missing from Anthropic's examples?** Anthropic stated that any remote MCP server can be integrated with Claude Code. It also said that new capabilities are constantly coming online because the server ecosystem is growing.